# Troubleshooting: a folder moved and Claude Desktop never asked about it

**Symptom:** You renamed or moved a folder connected to a Claude cloud session, Claude can't reach it, and Claude Desktop showed no prompt offering to keep it connected.

**Rule out a temporary cause first.** The prompt is held back while the Claude Desktop window is minimized or another folder prompt is open. Claude Desktop retries the next time Claude needs the folder, once at least a minute has passed.

**Check the version.** Sessions that Anthropic hosts need Claude Desktop 6.6395.0 or later, and sessions on your organization's own servers need a newer version.

**Then look for a case where Claude Desktop doesn't ask:**

| Area | No prompt when |
|---|---|
| System | You use Windows, Linux, or macOS 13 or earlier |
| History | The folder was last connected with a version lacking the prompt, even if you have updated since |
| Destination | The folder went to another drive or volume, the Trash, a protected folder, or a folder your organization doesn't allow |
| Drive | It is disconnected, is a network drive, or isn't in a Mac format |
| Connection | You connected the folder through a symbolic link |
| Location text | The old or new location is very long, or has symbols, emoji, or many spaces |
| Session | Claude is running a scheduled task |
| Deployment | Your organization deploys Claude Desktop with its own model provider and doesn't host sessions on its own servers |

**Fix:** In these cases, connect the folder to the session from its new location.